**Tool Reference: IHME GBD Connector**

The Claude marketplace page for the IHME GBD connector lists 24 tools. The connector gives Claude access to the Global Burden of Disease (GBD) study of the Institute for Health Metrics and Evaluation (IHME). It retrieves results directly from the GBD database and neither models nor generates new values. By prefix, the listed tool names sort into three sets.

**Six names begin with "build":**

```
build_choropleth_map
build_disease_children_profile
build_disease_profile
build_location_children_profile
build_location_profile
build_risk_outcome_profile
```

Five of these end in `_profile`. The exception is `build_choropleth_map`.

**Sixteen names begin with "get":**

```
get_actual_vs_expected
get_cause_burden
get_cause_trend
get_child_mortality_trend
get_etiology
get_fertility
get_hale
get_impairment
get_injury_burden
get_le_decomposition
get_life_expectancy
get_mmr
get_mortality_probability
get_multi_location_trend
get_percent_change
get_population
```

Three members of this set end in `_trend`: `get_cause_trend`, `get_child_mortality_trend` and `get_multi_location_trend`. Two end in `_burden`: `get_cause_burden` and `get_injury_burden`. The name `get_hale` contains HALE, the abbreviation that the listing uses for healthy life expectancy.

**Two names carry neither prefix:**

```
check_profile_cache
define_term
```

A person working with the connector asks Claude questions naturally and needs no special commands. Follow-up questions then narrow, broaden or challenge whatever the GBD database returned.